`mcpFileUploadsEnabled` and `mcpFileDownloadsEnabled` control file exchange between Claude and the managed `http` MCP servers that support it in Claude Desktop on 3P, version 19.28495.1 or later. With the first set to `true`, Claude can send files from the session's folders, and in a task also files that the user attached. With the second set to `true`, Claude can save files that these servers offer for download. Both keys default to off. Neither works in a HIPAA-ready organization on the Enterprise Admin Console or in Code sessions on an SSH host, and Code sessions in WSL need Claude Desktop 20.24353.0 or later for both.